# Claude Opus and Claude Sonnet across generations: prices and limits

Reading the Opus and Sonnet lines from oldest to newest shows base prices falling while token limits grow. Prices below are input / output per MTok, where MTok means one million tokens.

## Opus

The oldest entries, Claude Opus 4 and Claude Opus 4.1, cost $15 / $75 and have a 200K-token context window with 32K tokens of max output. Both are retired. Claude Opus 4 is still offered on Claude Models on Google Cloud (Google managed), and Claude Opus 4.1 is offered there and on Bedrock.

Claude Opus 4.6, 4.7, 4.8 and 5 share one price, $5 / $25, and one set of limits: a 1M-token window and 128K output. Claude Opus 5.5 keeps those limits at $4 / $20, which is also the price of the latest version, Claude Opus 5.6.

## Sonnet

Claude Sonnet 4 and Claude Sonnet 4.5 cost $3 / $15, with a 200K window and 64K output. They are retired too, each with a different exception: Claude Models on Google Cloud (Google managed) for Sonnet 4, and Amazon Bedrock (bedrock-runtime) for Sonnet 4.5.

Claude Sonnet 4.6 has the same $3 / $15 price but a 1M window and 128K output. Claude Sonnet 5 and Claude Sonnet 5.5 pair those larger limits with $2 / $10, matching the latest Claude Sonnet 5.6.

## The neighboring lines

Above Opus, Claude Fable 5.2 costs $8 / $40, while the older Claude Fable 5.1 and Fable 5 (1M window, 128K output) cost $10 / $50. Below Sonnet, Claude Haiku 5.5 starts from $0.10 for input and from $0.50 for output.